**The PDF I'm asking Claude to fetch is modest in size, well within limits as far as I can tell. So why `content_too_large`?**

The fetched file isn't measured alone. Claude's web fetch tool returns `content_too_large` when adding the PDF would take the whole request past the PDF page or size limits, and any PDFs and images already in the conversation count toward those limits. A modest document can therefore be the one that tips a crowded request over.

Go through the messages you are sending, take out PDFs and images that are no longer needed, and try again; that can be enough for the fetch to succeed. Adjusting `max_content_tokens` won't help here, because that parameter limits text content only and not binary content such as PDFs.